The `json:"-"` tag marks the special `JSON` field that every response struct in the Anthropic Go SDK includes. That field is a nested struct with one `respjson.Field` of metadata per property and an `ExtraFields map[string]respjson.Field` for properties the struct doesn't define. Each `respjson.Field` provides `.Valid()` and `.Raw()`. The illustrative type below shows the layout.

```go
type Animal struct {
	Name   string `json:"name" api:"nullable"`
	Owners int    `json:"owners"`
	Age    int    `json:"age"`
	JSON   struct {
		Name        respjson.Field
		Owners      respjson.Field
		Age         respjson.Field
		ExtraFields map[string]respjson.Field
	} `json:"-"`
}
```